Starting without a Claude account or a Claude Console organization doesn't prevent someone from connecting a third-party app: both can be created at no cost in the course of linking. Credits should be added before the app begins making requests. Approval itself is limited to users who hold the Admin or Billing role, in an organization that Anthropic bills directly. These are the eligibility rules for linked billing, the beta feature through which an organization pays Anthropic for Claude usage in an app.